# Questions and Answers on the Zoom Plugin's Linux Desktop Examples

The partner-built Zoom plugin in `anthropics/knowledge-work-plugins` has a guide, SDK Wrappers and GUI Integration, with Qt and GTK examples for the Zoom Video SDK on Linux. These answers cover building the Qt program and joining a session from the GTK one.

**Which CMake and C++ versions does the Qt example use?**
`VideoSDKQtDemo` declares `cmake_minimum_required(VERSION 3.14)`, so CMake must be 3.14 or newer. It selects C++17 with `set(CMAKE_CXX_STANDARD 17)`.

**Is Qt6 the only choice?**
The build file locates Qt with `find_package(Qt6 COMPONENTS Core Widgets REQUIRED)` and offers `find_package(Qt5 COMPONENTS Core Widgets REQUIRED)` as the alternative. Audio support comes from `find_package(ALSA REQUIRED)`.

**What does the Qt executable link against?**
Its `target_link_libraries` call lists `Qt6::Core`, `Qt6::Widgets`, `${ALSA_LIBRARIES}` and `${CMAKE_SOURCE_DIR}/lib/libvideosdk.so`. The last entry is the native Zoom SDK library.

**How does the GTK example respond to its Join Session button?**
It is written with GTKmm, the C++ wrapper for GTK, and connects the click signal to a method of `MainWindow`:

```cpp
m_joinButton->signal_clicked().connect(
    sigc::mem_fun(*this, &MainWindow::on_join_clicked));
```

**What does that handler send to the SDK?**
It makes two calls in order. The first is `initialize`, whose `ZoomVideoSDKInitParams` carries the domain `https://zoom.us`. The second is `joinSession`, whose `ZoomVideoSDKSessionContext` carries `sessionName` and `token`.

```cpp
ZoomVideoSDKInitParams params;
params.domain = "https://zoom.us";
m_sdk->initialize(params);

ZoomVideoSDKSessionContext context;
context.sessionName = m_sessionEntry->get_text().c_str();
context.token = m_tokenEntry->get_text().c_str();
m_sdk->joinSession(context);
```